An identity administrator named Greta wipes her saved sign-in for an HTTP MCP server between test runs. Afterward she notices that the access she approved has also vanished at the authorization server, although she meant to reset only her own side.

That is the default in the MCP Inspector TUI, the Inspector's terminal interface. The **Clear OAuth State** action on the Auth tab (`s` while the Auth pane is focused) also revokes the grant at the authorization server when that server advertises a revocation endpoint. The action disconnects a live connection as well.

To clear the TUI's OAuth state without revoking the grant, Greta sets `oauth.revokeOnClear: false` on that server's entry. The setting is per server, so her other entries keep the default behavior and revoke the grant on clear wherever a revocation endpoint is advertised.